Many blockchain transactions can cluster near the same fiat amount, so fiat value alone may not tell a user which one paid an invoice or bill. Shortened sender and recipient addresses and the token amount with its symbol are therefore displayed beside the fiat value, the timestamp and the truncated hash (`0xabcd…1234`). No more than 5 candidates appear, and a search without good matches ends in saying so and requesting the transaction hash. These rules govern Branch B, the invoice/bill path, of the `tres-invoice-bill-matching` skill in the TRES Finance plugin for Claude Code.